Callum built a handy template header for his Claude Code skills and now pastes it on top of every Markdown configuration file, including a short set of instructions about test files.

One header does not fit them all. Skills, command files, subagents, output styles and rules all read their configuration from YAML frontmatter, the block of fields at the top of the file, but each file type accepts its own set of fields. Names even differ between types: skills use `disallowed-tools`, while subagents use `disallowedTools`.

Callum's test instructions are a rule, a topic-scoped instruction file in `rules/*.md`, and a rule accepts only the `paths` field. With `paths:`, the rule loads on demand for matching files. Without it, the rule loads at session start. He removes `name`, `description` and `model` from that file.